# Questions and answers: why can't Claude reach my MCP tool in Claude Code?

These answers cover tools from MCP (Model Context Protocol) servers connected to Claude Code.

**I resumed a session and got `No such tool available`. Was the tool deleted?**
Timing may be the cause. After a resume, Claude can call a tool from the saved conversation before that tool's server has connected. Claude Code holds the call for at most 10 seconds during the server's first connection attempt and runs it once the tool shows up. A server that needs longer makes the call fail with that error.

**The server is listed in `/mcp` but marked as disabled. What happened?**
It was toggled off in that panel. The toggle stops Claude Code from connecting while leaving the configuration intact. The choice is stored per project in `~/.claude.json`, under `disabledMcpServers` or `enabledMcpServers`.

**Is `disabledMcpjsonServers` another name for `disabledMcpServers`?**
No. `disabledMcpjsonServers` and its counterpart `enabledMcpjsonServers` decide whether servers defined in a project's `.mcp.json` file are approved. `disabledMcpServers` and `enabledMcpServers` record the `/mcp` on/off toggle. The two pairs are unrelated.

**In a cloud session, some of a connected server's tools are missing. Could my repository be responsible?**
It could. A deny rule in the repository's `.claude/settings.json` can name a single tool or the tool's entire server and make tools unavailable to Claude. Delete the rule if your cloud session reads that file. A deny rule is only one of several possible causes of missing tools there.